A deployment pipeline at a weather-data company gets its credentials without anyone signing in, through a federation rule that grants the `org:admin` scope. An engineer adds a step to promote the on-call lead to admin, reasoning that the scope's name implies permission.

The scope alone doesn't settle it. In a Claude Console organization, an access token issued from a federation rule can't manage admins through the Admin API, even with `org:admin`. It can't invite an admin, grant a member the admin role, or change or remove an existing admin.

For a one-off promotion, an existing admin can sign in with the `ant` CLI and use the resulting access token, from an allowlisted address if IP allowlisting is on. If an automated job must manage admins, an admin can turn on **Allow API keys to perform sensitive actions**, accepting that a leaked key could then perform those actions too.